During an outage at a food-delivery company, Claude is helping in a long Slack thread but can't reach a payment partner's status host. The engineer on duty permits the host, then wonders whether the team must start a fresh thread for the change to apply.

A new thread isn't needed. The permission is a domain entry, a rule in a Claude Tag Bundle that allows or blocks Claude's requests to named hosts, managed through the Claude Tag API (beta, Claude Enterprise organizations only). Changes to domain entries arrive in existing Slack threads as well as new ones, within about a minute. The engineer can wait that long and ask Claude to retry in the same thread.

The same timing applies to restrictive changes. Adding a block or narrowing the allowed methods affects work that Claude already has in progress, so consider active threads before making the edit.